Every morning, Tomás opens a fresh conversation with his coding agent and types the same paragraphs: why the billing module is split from the orders module, which tests must pass, how he wants code styled. The logistics app he maintains has grown, and so has the briefing.

Anthropic's November 2025 guide "Using CLAUDE.md files: Customizing Claude Code for your codebase" names this problem directly. Users of AI coding agents end up explaining the same architectural decisions, testing requirements and code style preferences at the start of every conversation. The guide says the problem compounds as a codebase grows, because complex module relationships, domain-specific patterns and team conventions don't surface easily.

Its answer is a CLAUDE.md file, a configuration file that Claude Code automatically incorporates into every conversation. Tomás writes his briefing there once, and later conversations begin with that context.